Time lost to repetitive tasks, specialist skills missing from the team, and the difficulty of holding quality while moving fast are, by Anthropic's account, three resource constraints common to every startup. AI agents answer each one, Anthropic argues, by taking back the time, providing the expertise and keeping standards up at startup speed. The three-part framing comes from "Building AI agents for startups," dated November 3, 2025.